**I keep several Claude Code sessions open in my terminal and lose track of which one needs me. Can the terminal itself show that?**

It can if your terminal implements the Program Status Protocol, also known as OSC 7501. Claude Code added support for it in version 2.1.295 on October 8, 2026. A terminal that understands the protocol can display one of three states for Claude Code: working, waiting on you, or done. The display depends on the terminal, so the Claude Code update alone is not enough. Check that your terminal implements OSC 7501, and check your Claude Code version with `claude --version`.